# Worked example: pointing the TypeScript MCP client at servers on Windows

Dana has finished the TypeScript client from the Model Context Protocol (MCP) "Build an MCP client" tutorial and wants to try it on Windows with a Node.js weather server stored in `C:\projects\weather`. The client takes the command that starts a server and runs it.

**Build.** The TypeScript must be compiled before anything runs:

```bash
npm run build
```

**Test the server alone.** Before involving the client, Dana runs the server command by itself to see that it starts:

```bash
node C:/projects/weather/build/index.js
```

**Pass that command to the client.** Windows paths given to the client should use forward slashes or escaped backslashes. Both lines below work:

```bash
node build/index.js node C:/projects/weather/build/index.js
node build/index.js node C:\\projects\\weather\\build\\index.js
```

The word `node` appears twice for a reason. The first runs the client, and the second begins the server's own command. A relative path such as `./weather/build/index.js` is also valid, and the absolute form is the fallback whenever a relative one is not working.

**Switch to a Python server.** Dana's second server is a `uv` project in `C:\projects\notes` with an entry file named `server.py`. The pattern `uv --directory <folder> run <file>` makes such a server run with its own dependencies:

```bash
node build/index.js uv --directory C:/projects/notes run server.py
```

If this launch printed `spawn uv ENOENT`, Dana would make sure that the `uv` command is available. A `Connection closed` message would instead send Dana back to the server path and to running `uv --directory C:/projects/notes run server.py` directly.